**Q: I stored a `claude_proj_doc_...` ID a while ago, and now the Compliance API says it can't find it. What's the way to confirm whether it's really gone?**

Ask the project what it currently holds by listing its attachments:

```text
GET /v1/compliance/apps/projects/{project_id}/attachments
```

Look for your text project document in the result. A document missing from that list was deleted, which explains the 404 `not_found_error` with `No project document found with the provided id.`

If all you need is metadata, the deletion doesn't leave you empty-handed. A `claude_project_document_uploaded` activity record shows who uploaded the document, when, and to which project, although it doesn't include the document's name.